**Seeing how many Windows messages a Zoom SDK app handles**

To check whether Windows messages, which carry Zoom Windows SDK callbacks, are being processed, an app can count them while draining its queue. Each message removed is translated, dispatched and tallied, and a line of the form "Processed N messages" appears only if at least one was handled, so an empty queue prints nothing. The Zoom plugin in anthropics/knowledge-work-plugins (`partner-built/zoom-plugin`) provides this in its meeting-sdk skill's Windows message loop guide as the helper `ProcessMessagesWithDebug()`, whose body is:

```cpp
MSG msg;
int messageCount = 0;
while (PeekMessage(&msg, NULL, 0, 0, PM_REMOVE)) {
    messageCount++;
    TranslateMessage(&msg);
    DispatchMessage(&msg);
}
if (messageCount > 0) {
    std::cout << "Processed " << messageCount << " messages" << std::endl;
}
```